The message fragment `is not available for this session` is about what Anthropic offers. Claude Managed Agents (beta, header `managed-agents-2026-04-01`) returns it at session creation with status 400 and code `async_tools_unsupported`. It covers three situations: async tools aren't offered to the caller, they aren't offered for this session's configuration, or Anthropic has stopped offering them. Omit `async_tools` (`asyncTools` in Java and PHP, `AsyncTools` in C# and Go), or contact support.